**Explaining an approval or denial to Claude**

Sometimes a bare yes or no isn't enough, for example when you reject a shell command and want to tell Claude what to try instead. On most Claude Code permission prompts, Bash, PowerShell, file, and MCP tool prompts included, highlighting **Yes** or **No** and pressing `Tab` opens a comment field for that note. A note can't go with a choice that saves a rule or grants session-long approval, and prompts for WebFetch or the browser lack the field altogether.